The efficiency-first approach and the capability-first approach run in opposite directions through the Claude lineup. Efficiency-first implements on Claude Haiku 5.5, tests the use case thoroughly, evaluates performance against requirements, and upgrades only if necessary for specific capability gaps. Capability-first implements on Claude Opus 5.6, optimizes prompts, evaluates performance, and then tries a lower effort level or a more efficient model. Effort is the parameter that trades intelligence for speed and cost.